# How to roll out Claude Sonnet 5.6 in place of Claude Sonnet 5.5

The steps below cover behavior on the Claude Messages API that can shift without causing errors when `claude-sonnet-5-6` replaces Claude Sonnet 5.5.

1. **Choose an effort level deliberately.** Requests that omit effort ran at `high` on Claude Sonnet 5.5 and run at `medium` on Claude Sonnet 5.6. Specify `high` if you want the previous level, or try several levels on your own tasks before picking one.

2. **Compare token usage on whole requests.** Claude Sonnet 5.6 has the same tokenizer as Claude Sonnet 5.5, and also as Claude Sonnet 5 and Claude Haiku 5.5. Totals can still change, because the API may add a different number of tokens for your system prompt and tools. A handful of full requests against each model shows the difference.

3. **Shift traffic in stages.** On the Claude API, Claude Sonnet 5.6 and Claude Sonnet 5.5 share rate limits, and that sharing includes any custom limits you have. The ramp limit is separate for Claude Sonnet 5.6, so don't move a heavy workload all at once.

4. **Keep rollback simple.** If you send a conversation back to Claude Sonnet 5.5, pass along its entire history, including thinking blocks (the model's reasoning from earlier turns). Any blocks that the receiving model can't read are dropped by the API and aren't billed.

5. **Know what a rollback loses.** Claude Opus 5.6 is the only other model to which Claude Sonnet 5.6's reasoning carries over, so Claude Sonnet 5.5 continues without it. The loss is temporary if you preserved the history: once the conversation comes back, Claude Sonnet 5.6 can read its own blocks again.